**My worker queue can back up for hours. How long do I have to use a Claude resumption token before it goes stale?**

That depends on the kind of token. With Resumable Messages, the beta Messages API feature enabled by the header `resumption-2026-10-08`, a resumption token lets a follow-up request continue a stopped turn. It expires 24 hours after the response that returned it, so a backlog of a few hours fits within its lifetime.

An `available_on_other_model` token is much shorter lived and expires after 5 minutes. A queue that lags by hours would outlast it, so check the kind of token before queuing and send requests that use an `available_on_other_model` token right away.